**The credential helper in Claude Desktop on 3P**

Claude Desktop on 3P is the Claude desktop app running in third-party mode, where the `inferenceProvider` key selects the inference backend. One way to give it a credential is a helper script: an executable that prints the credential when the app runs it. The managed-configuration key `inferenceCredentialHelper` (string, shown as "Helper script", since version 1.2581.0) holds the absolute path to that executable. Besides the credential, the script can supply headers that are added to every model request.

The script has to exit with code `0`, and its standard output may hold exactly one of two things. The first is the bare token. The second is a JSON object that also carries headers:

```json
{"token": "...", "headers": {"Name": "Value"}}
```

Banners, prompts and log lines are not allowed on standard output. To let the script decide whether to prompt the user, the app sets `CLAUDE_HELPER_CONTEXT`.

Two further keys govern when the script runs again. `inferenceCredentialHelperTtlSec` ("Helper script TTL", since 1.2581.0) is an integer of 1 or more that gives the number of seconds the output stays cached. Its default is 3600, and the script runs again once the cache expires. `inferenceCredentialHelperSilentRefreshEnabled` ("Re-run helper for silent refresh", since 1.10628.0) is a boolean that defaults to true. It covers a credential that expires in the middle of a session: the app reruns the script to recover silently. A script that cannot run without user input should have this key turned off.

All three keys are consent required. A value delivered by a bootstrap server applies only after the user approves it, unless machine-scoped device management set that server's address; `trustBootstrapDelivery` overrides that default.